**Q: Multiagent coordination in Claude Managed Agents is generally available, right? I wasn't planning to pass any beta flag.**

It is a beta feature as of the Claude Cookbook multiagent recipe of May 3, 2026. The `multiagent` config, which defines a coordinator agent's team, is part of the Managed Agents beta, and so are its event types, such as `thread_created` and `thread_message_received`. The recipe's Python code defines the beta identifier once and passes it when it creates agents:

```python
import anthropic

BETAS = ["managed-agents-2026-04-01"]
client = anthropic.Anthropic()

a = client.beta.agents.create(
    name=name,
    description=description,
    model=MODEL,
    system=system,
    tools=tools,
    betas=BETAS,
)
```

The method itself also sits under the SDK's `client.beta` namespace.